A research team's report cites odd figures, and Pavel, their IT lead, wants to see what Claude searched for and which pages it opened.

His Claude Enterprise organization routes Claude for M365 traces to a custom OpenTelemetry collector. On each `agent.tool_execution` span, the content attribute `tool.input` holds the serialized tool input, truncated per the attribute size cap. For `web_search` and `tool_search_tool_bm25` it is the `query`.

For `web_fetch` it holds the `url_host` and the full `url`, including any query string. The user name, password, and the part after `#` are removed, and the values of seven specific query parameters are replaced by `REDACTED`. Text that is not an `http` or `https` address gets no `url`, and its `url_host` is `unknown`. Web fetch and tool search run only with a Claude account sign-in.